Which local process actually sent this? Yusuf, who administers a shared Linux build host, wants his TypeScript Agent SDK log to answer that for messages between Claude Code sessions without believing whatever the message claims.

The `peer` origin's `verifiedPeerPid` field (Claude Code v2.1.216 or later) is the process ID of the process that connected to the session's cross-session messaging socket. The kernel verifies it, and it is read from the connection itself, not from the payload.

It has limits. The field is absent when Claude Code can't verify the process, such as on Windows or for a message that didn't arrive through the socket, and a cross-session message without it should be treated as unverified. When another process forwards a message, the value identifies the forwarder rather than the author. Process IDs can also be reused, so Yusuf should record it as provenance and not use it as an authentication token.